Renee, a platform engineer, wrote a Claude Code extension that checks branch names. To see how often it fires, she had it append lines to a local log file, then ran a script to ship those files to the team's dashboards.

Her extension is a mod, code that runs in Claude Code as part of a plugin, and mods gained a direct route in Claude Code 2.1.333 (November 30, 2026). That release let any mod send its own records to the user's OpenTelemetry collector. The records arrive under the name `claude_code.plugin_event`.

Since Renee's team already has an OpenTelemetry collector, she can retire the log file and the shipping script, send her records from the mod, and filter her dashboards on `claude_code.plugin_event`.